**Q: What's the difference between the read and write playlist scopes for Zoom video management?**

Reading shows playlists and their contents, while writing changes them. The Zoom plugin's classic OAuth scopes reference, in Anthropic's knowledge-work-plugins repository, describes `video_mgmt_playlists:read` and `video_mgmt_playlists:read:admin` as "View playlists" and associates both with two APIs, List playlists and List playlist videos.

The write pair, `video_mgmt_playlists:write` and `video_mgmt_playlists:write:admin`, is described as "Manage playlists" and covers five APIs: Create a playlist, Update playlist, Delete playlist, Add playlist videos and Delete playlist videos. The two listing APIs do not appear among the write scopes' associated APIs. All four scopes are in the Zoom Video Management category.